A data engineer runs everything from Python notebooks. She wants a large batch of agents to check a report, and she assumes she would have to leave Python and set up a separate command-line tool to get it.

She can stay in Python. The Claude Agent SDK for Python bundles the Claude Code CLI that it drives, and dynamic workflows (runs in which Claude writes a JavaScript orchestration script that spawns subagents in the background) live in that runtime. A workflow can therefore be launched straight from Python code, and its progress can be streamed there.

Dynamic workflows require CLI v2.1.154 or later, which `claude-agent-sdk` 0.2.90 and up bundle:

```
pip install -U "claude-agent-sdk>=0.2.90"
```

The SDK basics she needs are `query()` and `ClaudeAgentOptions`, along with Python's async/await:

```python
from claude_agent_sdk import ClaudeAgentOptions, query
```